# The life of a custom tool call: opened by the agent, closed by the client

In Claude Managed Agents (beta, header `managed-agents-2026-04-01`), a custom tool is executed by the developer's client. Each call therefore has two ends, and an async tools client written in Python is responsible for joining them.

The call opens with an `agent.custom_tool_use` event on the session's stream. Three of its values matter. `event.name` tells the client which tool was requested, `event.input` holds the arguments to pass to the client's code, and `event.id` identifies this particular call.

The call closes when the client sends a `user.custom_tool_result` event. The client fills in four fields, and `custom_tool_use_id` is where `event.id` returns:

```python
client.beta.sessions.events.send(
    session_id,
    events=[
        {
            "type": "user.custom_tool_result",
            "custom_tool_use_id": event.id,
            "content": [{"type": "text", "text": "Deployed to staging."}],
            "is_error": False,
        },
    ],
)
```

Observe that `content` is a list of blocks here, even for one sentence of text.

Failure does not close a call. Until some result arrives, the call remains open, so an exception has to be converted into a result. Suppose a `deploy` tool receives input with no branch and raises `ValueError("branch is required")`. The client catches it and changes two values:

```python
try:
    text, is_error = run_deploy(event.input), False  # run_deploy is your own code
except Exception as error:
    text, is_error = f"Deploy failed: {error}", True
```

The event then carries `Deploy failed: branch is required` as its text and `is_error` set to true.

One more property affects when the client may begin: the call's permission outcome. A program that starts work directly on the `agent.custom_tool_use` event and never examines that outcome should be used only with tools set to `always_allow`. Custom tools created through the API receive `always_allow` by default.